**`tool_removal` under the inline tools beta**

`tool_removal` is the system-message block that stops offering a tool to Claude from its position onward. The `inline-tools-2026-09-15` beta header for the Claude Messages API lets additions carry full definitions, but removals still identify the tool with a reference:

```json
{
  "role": "system",
  "content": [
    { "type": "tool_removal", "tool": { "type": "tool_reference", "name": "get_weather" } }
  ]
}
```

Removal is reversible. Later in the same conversation, a `tool_addition` block can re-offer the tool or define it again.